**Q: How does the Claude Cookbook RAG guide decide whether my pipeline's answer is right? Is it string matching?**

No, a Claude model acts as the judge. In the end-to-end evaluation of the Claude Cookbook guide "Retrieval augmented generation" (published July 2, 2024), the judge receives the Generated Answer, which is what the RAG (retrieval augmented generation) pipeline produced, and compares it with a reference Correct Answer. Claude 3.5 Sonnet was the judge in the recorded run.

The judge replies in a fixed tagged format. Its reasoning goes in `<explanation>` tags, its verdict of `true` or `false` goes in `<is_correct>` tags, and `<content>` tags wrap both:

```
<content>
<explanation>The Generated Answer is correct. ...</explanation>
<is_correct>true</is_correct>
</content>
```